Developers who want Claude Opus 5.5 to perform computer use, meaning work in which the model operates a computer, have a platform-specific requirement to meet. If the model is called through the Claude API or Google Cloud, Anthropic says that computer use needs one particular toolset, whose name ends in the digits 20260801:

```text
computer_toolset_20260801
```